A value that is either a cat or a dog, never both, shows how the Anthropic Go SDK models either-or request values. You fill exactly one field, and the JSON contains whichever field is non-zero; setting a second is not allowed. To check a field's status, use `param.IsOmitted()`. These fields, such as `OfCat *Cat` and `OfDog *Dog` on an example `AnimalUnionParam`, are tagged `json:",omitzero,inline"` and make up what the SDK calls a request union.

```go
animal := AnimalUnionParam{
	OfCat: &Cat{Name: "Whiskers"}, // OfDog stays zero
}
```